**Q: Every plugin I list through the Claude Enterprise Plugins API has a `marketplace_id`. I assumed there was one company-wide store. Are there several?**

There can be several. In the Plugins API, a marketplace is a container of plugins, and each one has two defining properties: an owner and a source. The organization owns its own marketplaces, and individual members can also have personal marketplaces. The source says how plugins get in, either by upload or by synchronization from a Git repository.

To find a marketplace's ID, call the list endpoint with an Enterprise Admin API key that has the `read:plugins` scope:

```
GET /v1/organizations/plugin_marketplaces
```

To look up a single marketplace, use `GET /v1/organizations/plugin_marketplaces/{marketplace_id}`.